**Updating instructions in a running Managed Agents session**

*Can I edit my agent's `system` field while a Claude Managed Agents session is running? I need to add a rule partway through.*

The agent's own `system` field is fixed for the length of a session, so editing it is not an option. Managed Agents supports mid-conversation system instructions through an event instead: send a `system.message` event. The instruction takes effect on that turn and continues to apply on every later turn. The mechanism differs from the Messages API, where you append a `role: "system"` message to `messages`. Check that your model and platform support the feature in Managed Agents. On the Claude API, for example, Claude Opus 5.6 and Claude Sonnet 5.6 are among the supported models.